Decagon is a software platform that powers customer support. It uses Claude, Anthropic's AI model, to create AI agents that deliver hyper-personalized customer service 24/7. The platform integrates with the ticketing systems and customer databases that an enterprise already has. According to Anthropic's Decagon case study, this integration allows enterprises across diverse industries to provide white-glove support at scale, covering everything from simple inquiries to complex processes that previously required human agents.